Tenants in an apartment complex report leaks and broken heaters through a chat that can run for many turns. The developer wants follow-up requests to carry only the tenant's newest line and is about to hand-code the request field and headers.

Message threads (beta) let the Messages API hold a conversation briefly on the server. The recommended route in Python and TypeScript is Anthropic's SDK thread helper, `client.beta.messages.thread(...)`, rather than setting the `thread` field manually. It adds the `message-threads-2026-08-12` beta header, which every request of a thread needs, and creates the thread on the first turn. It requires Python `anthropic` 2.2.0 or TypeScript `@anthropic-ai/sdk` 1.2.0, or later.

```python
import anthropic

client = anthropic.Anthropic()
thread = client.beta.messages.thread(
    model="claude-opus-5-6",
    max_tokens=16000,
    system="You take maintenance requests for Elm Court.",
)
thread.send({"role": "user", "content": "The kitchen tap is dripping."})
```